**Timeline: models, effort and context in Claude Code 2.1.72 to 2.1.75**

Claude Code, Anthropic's agentic coding tool for the terminal, changed how users pick and tune models over four consecutive releases.

**2.1.72.** Effort levels were reduced to three: low, medium and high. The max level was removed. The levels got new symbols (○ ◐ ●), and a brief notification replaced the persistent icon. Running `/effort auto` returned the setting to its default. The same release brought back the `model` parameter on the Agent tool, which lets a single invocation override the model, and added the `ExitWorktree` tool for leaving an `EnterWorktree` session.

**2.1.73.** The `/effort` command began working while Claude is still responding, as `/model` does. On Bedrock, Vertex and Microsoft Foundry, the default Opus model moved from Opus 4.1 to Opus 4.6. A new setting, `modelOverrides`, let users map entries in the model picker to custom provider model IDs, with Bedrock inference profile ARNs as one example.

**2.1.74.** The `/context` command gained actionable suggestions. It started identifying context-heavy tools, memory bloat and capacity warnings, with specific optimization tips.

**2.1.75.** Opus 4.6 received the 1M context window by default on Max, Team and Enterprise plans. Before this release, the 1M window required extra usage.

Two of these entries concern Opus 4.6 but apply to different groups. The 2.1.73 change set which Opus model was the default on three providers, while the 2.1.75 change set the default context window on three plans.